`client.Beta.Organization.Providers.Google.Projects.DataControls` is a beta service in the Anthropic Go SDK with two methods for the data controls of a Google project. `Get` reads them with GET /v1/organizations/providers/google/projects/{project_number}/data_controls, and `Update` changes them with POST on the same path. Both identify the project by its project number, passed as a string, and both return `*anthropic.BetaGoogleManagedProjectDataControls`.

```go
client.Beta.Organization.Providers.Google.Projects.DataControls.Get(ctx context.Context, projectNumber string, query anthropic.BetaOrganizationProviderGoogleProjectDataControlGetParams) (*anthropic.BetaGoogleManagedProjectDataControls, error)
client.Beta.Organization.Providers.Google.Projects.DataControls.Update(ctx context.Context, projectNumber string, params anthropic.BetaOrganizationProviderGoogleProjectDataControlUpdateParams) (*anthropic.BetaGoogleManagedProjectDataControls, error)
```